The model needs each tool result in order to continue, so in Claude Managed Agents (beta) those results travel with the conversation history to the Anthropic-operated Managed Agents service. Running tools on your own machines leaves this flow in place. Compliance coverage and the retention period for conversation history are likewise the same for both options, the cloud environment and the self-hosted sandbox.